**Q: I added a cron string to my listener's `config` object in the claude-agent-sdk-demos email-agent demo. That's where the schedule goes, right?**

No, the schedule lives elsewhere. In the email-agent demo, a listener's TypeScript `ListenerConfig` holds `id`, `name`, an optional `description`, `enabled` and `event`, with no field for a schedule. Setting `event: "scheduled_time"` marks the listener as time-based, and the cron expression belongs in the scheduler configuration.

The `daily_summary` example mentions its schedule only in a comment:

```typescript
export const config: ListenerConfig = {
  id: "daily_summary",
  name: "Daily Email Summary",
  enabled: true,
  event: "scheduled_time"
  // Schedule with cron: "0 9 * * *" in scheduler configuration
};
```

Move your cron string to the scheduler configuration. For a 9am run like that example's, use `"0 9 * * *"`.